Omar runs the Claude apps gateway in a pod whose forward proxy refuses `CONNECT` to IP addresses, so he turned on proxy-only egress. In that mode (v2.1.277 or later), the gateway sends hostnames to the proxy without resolving them. He never set a proxy option for sign-in and wonders which route identity provider (IdP) traffic takes.

While proxy-only egress is active, IdP requests follow the proxy, and the gateway sends the proxy each IdP hostname without resolving it first. To keep IdP requests direct, he would set this in `gateway.yaml`:

```yaml
oidc:
  use_proxy: false
```

One warning applies: in this mode the gateway doesn't check the address that a proxied hostname resolves to. Proxy-only egress should be on only when the proxy's allowlist is at least as strict as the gateway's own check, since a proxy that connects anywhere removes the SSRF guard for those requests.